**Briefing: what omission and removal mean in `anthropic_beta_agent`**

Leaving a setting out of an `anthropic_beta_agent` configuration in the Anthropic Terraform provider has different effects depending on the attribute. Three cases deserve attention before a configuration is trimmed.

**Execution identity.** The `execution_identity` attribute sets the execution principal for the agent's runs through one of its optional nested blocks, `aws_role` and the attribute-free `service_account`. Omitting it, sending null, or sending `{"type": "service_account"}` stores the default.

**Capability switches.** Under `multiagent.multiagent_20261001`, three optional settings have defaults. The `advisor` setting, which decides whether the session's primary thread can consult an advisor model, is disabled by default. Both `subagents`, which lets the agent spawn session threads, and `workflows`, which lets it start workflow runs, are enabled by default. Taking any of the three out of the configuration keeps the current value and does not restore the default. For `advisor` and `subagents`, the state is written as a nested `enabled` or `disabled` block, so an advisor that was turned on is turned off explicitly:

```terraform
multiagent = {
  multiagent_20261001 = {
    advisor = { disabled = {} }
  }
}
```

**Versions of spawned agents.** A coordinator names agents that it may spawn in `multiagent.coordinator.agents`, and an `agent` entry there has an optional `version`. When that value is left out, the entry remains on whichever version was latest at the time the agent was added. Removing the value later keeps the current version. The entry jumps to the latest version when its `id` changes or when it moves to another position in the list.